**Finding the MCP server URL on a listed vault credential**

The address `https://example-server.modelcontextprotocol.io/sse` appears on the sample credential in Anthropic's example response for the Claude API's beta List Credentials endpoint (`GET /v1/vaults/{vault_id}/credentials`). It is an MCP (Model Context Protocol) server URL, stored under the key `mcp_server_url`. Next to it sits a `type` key with the value `"static_bearer"`. Neither is at the top level of the credential, whose own `type` is `"vault_credential"`; both are inside the object named `auth`.

```json
{
  "type": "vault_credential",
  "auth": {
    "mcp_server_url": "https://example-server.modelcontextprotocol.io/sse",
    "type": "static_bearer"
  }
}
```